A team uploads a slide handout to the Claude Files API with a one-day expiry, then learns that the workshop runs for three days. The expiry on that file can't be adjusted, because it is fixed at upload and its clock started then. Planning the lifetime in advance means choosing the right `expiresInSeconds` on `FileUploadParams` in the Claude Java SDK (2.56.0 or later, no beta header). This setting should not be treated as a guaranteed-deletion control.

```java
FileUploadParams params = FileUploadParams.builder()
    .file(Paths.get("/path/to/doc.pdf"))
    .expiresInSeconds(259200L) // three days from the upload
    .build();
```